Leaving a member unmentioned, giving it `{}` or spelling out its default all produce the same outcome in a Claude Messages API computer use or browser use toolset: the member keeps its default settings. Only two settings can be changed per member, `enabled` and `defer_loading`. A misspelled member name or a third field gets the request rejected, and so does switching off every member, where dropping the whole entry is the correct approach. These rules govern the toolset entry's `configs` field.